Small merchants and first-time entrepreneurs often cannot afford dedicated specialists in marketing, analytics, inventory management and customer engagement, which creates barriers to a first sale and to ongoing growth. Meanwhile, internal teams at the e-commerce platform serving them wanted quicker ways to build tools that did not bottleneck on engineering resources. Anthropic's enterprise AI transformation guide for retail describes these as the two challenges behind Shopify's deployment of Claude.